**Why gateway pods on a peered VPC can't reach Cloud SQL**

VPC peering is non-transitive, and a Cloud SQL private IP is itself reached over a peered network. A GKE cluster on some other VPC that is merely peered to the database's VPC therefore has no path to the database. For Claude apps gateway, which keeps its store in a private-IP Cloud SQL for PostgreSQL instance in the Google Cloud example deployment, this means the cluster belongs on the very VPC that Cloud SQL uses. When creating a cluster, put it there by giving `gcloud container clusters create` the flags `--network="$VPC" --subnetwork=cc-gateway-subnet`, where `$VPC` is the Cloud SQL network.